Nadia trains new hires who use assistive technology. A trainee has just launched Claude Code and asks how to tell, by ear alone, whether the speech-friendly output is active, and which of his several configuration attempts did the job.

Claude Code answers both questions at startup. When screen reader mode is on, the first line it prints confirms the mode and names the method:

- `[Screen Reader Mode: on via flag]` comes from running `claude --ax-screen-reader`.
- `[Screen Reader Mode: on via env]` comes from setting `CLAUDE_AX_SCREEN_READER` to `1`.
- `[Screen Reader Mode: on via settings]` comes from `"axScreenReader": true` in the user settings file.

Screen reader mode is the opt-in interface of labeled plain-text lines for VoiceOver, NVDA and similar tools. Knowing the method also tells the trainee what to reverse if he wants the mode off.